# Code review: a Claude Code `env` block proposed for server-managed settings

The author wants error reporting left running, a longer timeout, a different profile directory, and a custom `Host` header.

```json
{
  "env": {
    "DISABLE_ERROR_REPORTING": "false",
    "API_TIMEOUT_MS": "1200000",
    "ANTHROPIC_CONFIG_DIR": "~/profiles",
    "ANTHROPIC_CUSTOM_HEADERS": "Host: gateway.example.com"
  }
}
```

**`DISABLE_ERROR_REPORTING`: blocking.** On/off variables in Claude Code generally treat `0`, `false`, `no`, and `off` as off and `1`, `true`, `yes`, and `on` as on, whatever the casing. This variable is an exception: Claude Code only checks that it is set, so `"false"` activates it, exactly as `"0"` would. Delete the line or use `""`. `DISABLE_TELEMETRY`, `CLAUDE_CODE_DISABLE_NONESSENTIAL_TRAFFIC`, and `CLAUDE_CODE_TMUX_TRUECOLOR` behave the same way.

**`API_TIMEOUT_MS`: fine as written.** You asked about a more readable spelling. Numeric variables such as timeouts, token budgets, and retry counts accept separators and scientific notation, so `64_000` means 64000 and `2e3` means 2000. Some variables are documented as plain digits only, so confirm the rule for a variable before changing its spelling.

**`ANTHROPIC_CONFIG_DIR`: blocking.** This relocates the Anthropic configuration directory that holds Anthropic profiles. No shell processes values in a settings file, so `~` stays as typed. Write an absolute path.

**`ANTHROPIC_CUSTOM_HEADERS`: be aware.** `Host` falls among the credential, org or tenant, routing, and API-behavior headers, as does `Authorization`. When server-managed settings deliver such a value, it counts as a setting that needs approval. If this line moved to project or local settings, it would follow the rules for when `env` values apply.